When your code handles Claude's browser calls itself and sees `left_click` in a block's `name`, that value is the action to perform, and `input` contains only the parameters for `left_click`. Actions like this one, along with `navigate`, `read_page`, `type` and `screenshot`, are the member tools of the Claude API's browser toolset, `browser_toolset_20260801`. What identifies the `tool_use` block as a browser toolset call is this field:

```json
"toolset_name": "browser"
```